# Design note: the user stands between an MCP App and Claude

An MCP App that renders in Claude can call `app.sendMessage` from a view, meaning one rendered instance of its UI. Claude acts on that message only with the user's agreement, and this shapes both the wording of the message and what the view displays afterward.

**How agreement happens.** A user may already have agreed to the app's messages. Otherwise, once Claude accepts a message, it either prompts the user to allow it or drops the text into the user's message box for them to send.

**Wording.** Since the user is the one who agrees, write the message as a request that a person can read and say yes to. Include everything Claude needs in the message itself. For a shopping list app, "Plan three dinners from this shopping list: milk, eggs, rice, and spinach." meets both goals: it reads as a request and it carries the items.

**What the user may see.** When the view's text fills the message box, Claude can show a caution above the box that begins "Use caution before running this prompt." A draft that the user already has in the box isn't overwritten unless they agree to that.

**What the view can claim.** The call can resolve with no error while the user is still deciding, and the result doesn't tell the view whether they agreed. The interface therefore shouldn't announce that Claude read the message. A neutral line such as "Continue in the conversation." points the user to the right place without asserting an outcome.